**Q: I assume Modern Web Guidance needs an API key for its search. Where do I get one?**

You don't need one. Modern Web Guidance, the Claude marketplace plugin that supplies coding agents with current web best practices, requires no API keys. Its skill finds the relevant guides with a search model that works offline and is described in the plugin's listing as CPU-efficient. When the agent needs guidance on a web feature or use case, that offline model performs the lookup, so there is no key to obtain or enter before the search will work.